A student wrote a sign-in listener for his Windows meeting project with just the one method he cared about, and he asks what else the class is missing. The Zoom plugin's Windows Meeting SDK skill (Anthropic's knowledge-work-plugins repository) says a class implementing `IAuthServiceEvent`, the authentication event interface of the Zoom Meeting SDK for Windows, must implement all 6 pure virtual methods. One is `onAuthenticationReturn(AuthResult ret)`, which receives the authentication result. The skill's example gives the other five empty bodies:

```cpp
void onLoginReturnWithReason(LOGINSTATUS ret, IAccountInfo* info, LoginFailReason reason) override {}
void onLogout() override {}
void onZoomIdentityExpired() override {}
void onZoomAuthIdentityExpired() override {}
#if defined(WIN32)
void onNotificationServiceStatus(SDKNotificationServiceStatus status, SDKNotificationServiceError error) override {}
#endif
```

The last method, `onNotificationServiceStatus`, is wrapped in `#if defined(WIN32)`. He adds these five to his class beside the one he already wrote.